**New to this team. How can I tell whether Claude can see our Jira or GitHub from our Slack channel?**

Ask Claude Tag directly in that channel:

```text
@Claude what can you access from this channel?
```

That message checks which connections the channel has. A connection links Claude to an outside tool, such as an issue tracker (Linear, Jira, or Asana) or a code host (GitHub). If the one you need is missing, an admin can add it. The check is worth running before you paste project-tracking prompts, because an issue-tracking connection adds tracker state to digests and a code connection lets Claude check pull request and review state.